Twelve core event types are emitted by Zoom Smart Embed, and not all of them are call events. SMS logging has `zp-sms-log-event`, saving has `zp-save-log-event` and `zp-notes-save-event`, and contacts have `zp-contact-search-event` and `zp-contact-match-event`. Together with seven call-related types, these five complete the count given in the Smart Embed Event Contract, a phone-skill reference file of the Zoom plugin for Claude in Anthropic's knowledge-work-plugins repository.